**`organization_shared` and `platform`**

`organization_shared` is the value for `connection_type`, and `platform` is the value for `connection_auth_target`, in a pushed authorization request, the POST that carries an approval's details from your back end to `auth.claude.com`. This pair marks the request as one for Linked billing, the Claude Platform OAuth beta that bills Claude API requests to a customer's Claude organization.

```json
{
  "connection_type": "organization_shared",
  "connection_auth_target": "platform"
}
```

The rest of the body's fields are omitted here.